**Q: I run a plant-care app. Users upload leaf photos, and I have my own article index. Can Claude use both and credit my articles?**

Yes, through two Claude Platform features. Vision handles the photos: Claude can read and analyze images that you send to it.

For the articles, run your own search and pass the hits as search results, which are content blocks that hold your own results along with a source and a title. Claude can cite those blocks the same way it cites web search results, so an answer about yellowing leaves can point back to the article from your index that supports it.